# Design note: a stop-reason-driven conversation layer for Claude on Amazon Bedrock

**Context.** Our Python service lets Claude use tools through Amazon Bedrock. It starts with one datetime tool, and more tools are planned.

**Constraint.** We cannot treat all turns alike. Across a multi-turn conversation, a response from Claude might ask for a tool or might answer outright, and the service must deal gracefully with either.

**Decision 1: branch on the stop reason, not on the question.** The stop reason is the response field that says why Claude stopped generating. The loop continues while it equals `"tool_use"` and exits otherwise. The service does not classify user input in advance. Two test prompts cover both paths: "What time is it?", where Claude calls the datetime tool, and "What is 1+1?", where Claude replies with no tool call. One loop serves both, with no code specific to either.

**Decision 2: gather text from all parts.** A response is a list of content parts, held here in `parts`. We do not rely on the first part being text. The service filters for parts that have a `"text"` key and joins them:

```python
"\n".join([p["text"] for p in parts if "text" in p])
```

This is sturdier than reading a fixed position in the list.

**Consequence for growth.** Adding tools leaves the control flow intact. Whatever combination of tool use and direct answers a conversation produces, the same loop processes it, so the design scales with the tool set.

**Rejected alternative.** Assuming that every turn involves a tool was ruled out, since it ignores the direct-answer case.